**Q: MCP lessons from Anthropic: just tools, or resources and prompts as well?**

All three are taught in the "Model Context Protocol" module of the Claude Academy course "Building with the Claude API" (MCP is the abbreviation for Model Context Protocol). The module starts with Introducing MCP, MCP clients and Project setup. Tools come next in Defining tools with MCP, followed by The server inspector and Implementing a client. Resources have two lessons, Defining resources and Accessing resources. Prompts also have two, Defining prompts and Prompts in the client. A quiz on Model Context Protocol comes last.